The prompt behind a city's pothole-reporting app has grown into a wall of pleading: "Reply with JSON only. Never skip a field. Use true or false, not yes or no." Residents send photos and descriptions, Claude pulls out the street and sorts the issue into a category, and some replies still fail to parse.

Structured outputs on Claude Platform are meant for this situation. They fit when a developer gets invalid JSON, missing fields, inconsistent types or other schema violations even with careful prompting. They also suit four kinds of task: extracting data from text or images, sorting content into categories, generating structured reports and formatting API responses. The pothole app does the first two.

Instead of adding more instructions, the developer describes the fields as a JSON schema and sends it in `output_config.format` with `type: "json_schema"`, using a supported model such as `claude-opus-5-6`.